An infrastructure engineer operates self-hosted runners for Claude Code and tracks how they exit. Over a few upgrades, runners whose job had been replaced by a newer one exited with 0, and after the next upgrade they exited with 1.

The changelog for Claude Code accounts for this. For a self-hosted on-demand runner whose work order was superseded, versions 2.1.321 and 2.1.322 had changed the exit code to 0. Version 2.1.323 reverted it to 1. Any script the engineer adjusted to expect 0 during those two releases needs to expect 1 again on 2.1.323. The revert concerns on-demand runners with a superseded work order, so that is the case to look for in his monitoring.